A QA manager approved Opus 5 for his team after a round of trials and listed it in the Claude Code settings. He is surprised to find Opus 5.5 in the picker, since nobody has evaluated it yet. The list reads:

```json
{
  "availableModels": ["claude-opus-5"]
}
```

In Claude Code's `availableModels` allowlist, an entry such as `claude-opus-5` also permits later releases that extend it, such as Opus 5.5, as soon as Claude Code supports them. Two managed settings let him hold a release back. `deniedModels` lists models to block even when the allowlist permits them. `availableModelsMatch`, set to `"exact"`, makes each model ID in the list permit only the version it names. Both require Claude Code v2.1.283 or later, and earlier versions ignore them, so he also sets `requiredMinimumVersion` to keep those versions from starting.